Once in any 30-day period is the most often that a Claude Platform company should swap the identity it sends for an end customer served with zero data retention (ZDR), and the expectation is that it stays the same. A swap needs preparation, because the replacement has to be marked ZDR-eligible before its ID goes out on requests. These rules govern replacing an end customer's user profile.